**In a calculator tool for Claude, I wrote `when "+"` to match the operator field. Should that be a string or a symbol in Ruby?**

Match symbols. With the Anthropic Ruby SDK, a tool's inputs are declared in a class that inherits from `Anthropic::BaseModel`. Each field gets a name and a type, as in `required :lhs, Float`. A field limited to a fixed set of values uses `Anthropic::InputSchema::EnumOf` as its type, with the allowed values in square brackets. When those values are written as symbols such as `:+`, the tool's `call` method compares against the same symbols.

```ruby
class CalculatorInput < Anthropic::BaseModel
  required :lhs, Float
  required :rhs, Float
  required :operator, Anthropic::InputSchema::EnumOf[:+, :-, :*, :/]
end

class Calculator < Anthropic::BaseTool
  input_schema CalculatorInput

  def call(expr)
    case expr.operator
    when :+ then expr.lhs + expr.rhs
    when :- then expr.lhs - expr.rhs
    when :* then expr.lhs * expr.rhs
    when :/ then expr.lhs / expr.rhs
    end
  end
end
```